`"display": "summarized"` is the setting inside the Messages API `thinking` parameter for reading interleaved thinking, the reasoning Claude does between tool calls. In the Anthropic Python SDK, with a model such as `claude-opus-5-6`, the argument looks like this:

```python
thinking={"type": "adaptive", "display": "summarized"}
```

Read the thinking blocks in each response of the tool loop. When a request returns a tool result, its response can start with thinking about that result.